The agent on a session's primary thread is not tied up by a workflow run in Claude Managed Agents (beta). The server executes the run, one execution of a program that agent wrote, in the background, so the agent may continue working, check on the run, or end its turn. Several runs can be open in a session at once. Your client follows them on the session's event stream, where phase events show progress through each run's named stages.